**What the app can do** is a field in the Claude Console form that creates an OAuth app for signing in with Claude (beta), and for this purpose it takes only **Sign in with Claude for individuals**. Two neighboring fields also shape the app. **Authentication mode** records the client type, confidential or public. **App name** holds the name shown to users when they approve a sign-in.